The presentation pass is step 8 of the math-olympiad skill and runs only after correctness is established. A fresh presentation agent takes the verified proof, loads `references/presentation_prompts.md` and asks what the simplest way to say it is, which lemmas should be inlined and which should stand alone, whether anything is overkill (such as constructing a double exponential when linear suffices), and whether a 3-line hindsight proof exists now that the answer is known.